**Prioritizing and planning work by dragging in Canopy**

Ranking issues and assigning them to sprints are both meant to happen by dragging, on a list that also shows story point totals and sprint sections with their capacity. Several issues can be selected at once and acted on in bulk, and the list can be grouped three ways: by epic, by assignee or by priority. That list is the backlog of Canopy, a JIRA-like project management application, as laid out in `prompts/canopy/BUILD_PLAN.md` in the archived GitHub repository anthropics/riv2025-long-horizon-coding-agent-demo.